# Practice problems: reading linked billing responses from the Claude API

These problems concern linked billing (beta, Claude Platform OAuth), in which a customer's Claude organization pays for requests that your app sends. Behavior can change during the beta.

**1.** A customer-billed request returns 503 `overloaded_error` with a `retry-after` header. Was the customer charged, and what comes next?

*Answer:* No charge was made. The Claude API couldn't confirm whether it can bill the customer, so it didn't serve or bill the request. Retry with backoff, waiting at least as long as the header says.

**2.** Can a request that bills no customer get that 503?

*Answer:* Yes, when the Claude API can't read your organization's billing settings.

**3.** On the 24th of the month, requests return 429 `enforced_spend_limit_reached`. A colleague suggests resending them at your own expense while the customer raises their cap for your app. Will either step work?

*Answer:* Neither will. The limit reached is the monthly spend cap of your organization's usage tier, which the customer can't affect, and resending doesn't help no matter who pays. Request a higher monthly spend cap or wait until the next month begins (UTC).

**4.** Just after your app refreshes a customer's OAuth tokens, a 401 `authentication_error` arrives with "revoked" in `error.message`. Has the customer disconnected?

*Answer:* The message alone doesn't show that, since a refresh also revokes the earlier access token. Resend with the newest token.

**5.** Anthropic has limited your organization to billing customers. What happens when you create a Message Batch?

*Answer:* The call returns a `403 permission_error` with no error code. An organization under that limit can't use Message Batches.